**Practice problem: what runs when a restored server boots?**

*Setup.* A team backed up its self-hosted Claude Managed Agents database on release 0.20.0. At that time, two scheduled deployments were active and one dynamic workflow run was open. Afterward, someone archived the first scheduled deployment, edited the second one's schedule, and let the workflow run finish. The team has now restored the backup, swapped the databases, and not yet started a server.

*Question 1: Does the archived deployment stay quiet?* No. Scheduled deployments follow the schedules stored in the backup, regardless of later archiving, pausing or editing. The first one runs again, and the second reverts to its earlier schedule.

*Question 2: How does the team prevent that?* It pauses all of them and saves the output, which lists the IDs that were paused:

```sql
UPDATE deployments SET paused = TRUE, next_run_at = NULL
  WHERE archived_at IS NULL AND NOT paused RETURNING id;
```

A Kubernetes operator runs this connected to `<database>` as `<role>`. A Docker Compose operator runs it through `psql` in the `postgres` container, from the old Compose directory.

*Question 3: What happens to the finished workflow run?* It was open when the backup was taken, so the server resumes it, and it can repeat its actions. If it must not continue, the team lists and ends runs with `cma-server sched` while no server is running.

*Question 4: Would a backup from a release before 0.20.0 change the answer?* Yes. Work that restarts with the server is a concern for backups taken on 0.20.0 or later. For an earlier backup, the team skips stopping schedules and workflows.